PayPal described its approach to AI adoption in a quote in its Claude case study: "In 2025, we gave our employees access to the leading AI tools and let the results speak for themselves." The quote went on to call Claude a trusted collaborator at PayPal, and the evidence it gave was that the company's people turned to Claude as "an everyday thought and execution partner."